**`name` on Update User Profile**

`name` is an optional body parameter of the Claude API's Update User Profile endpoint, `POST /v1/user_profiles/{user_profile_id}`, typed as string or null. If present, it replaces the name stored on the user profile, the record of an entity that a platform serves. If omitted, the stored name is left unchanged. Its length must be between 1 and 255 characters (`minLength: 1`, `maxLength: 255`).

```json
{
  "name": "Example User"
}
```